**My nav bar goes wrong somewhere between desktop and phone size. Should I pin down the exact width before I change anything?**

Yes. Anthropic's article "Build responsive web layouts" (October 10, 2025) advises starting by identifying the exact viewport width where the navigation breaks, using the browser's responsive mode. That is the dev tools view in which the viewport width can be dragged until the failure appears.

The article lists three common issues to look for: navigation items wrapping unexpectedly, insufficient space for menu text, and dropdown menus extending beyond the viewport's boundaries. After that, it suggests asking Claude to analyze the navigation structure and propose approaches.